As subagents are turned into skills and tools in a main agent, a new tool can make older pieces redundant, namely tools that a subagent had or rules that were kept in a prompt. Anthropic's single-agent-loop-kit has the builder note those pieces in the new tool's specification, ahead of writing its code. The place for that list is the field named "Replaces" in the kit's tool spec template, `skill/templates/tool_spec.md`.